An advertiser who runs live accounts on TikTok, LinkedIn, Snapchat, Pinterest, Reddit or Meta (Facebook and Instagram) and wants to create ads, manage them and report on them from within Claude can find a plugin for that in the Claude marketplace. Its full name is "Social Ads by OG: TikTok, LinkedIn, Meta, Snapchat, Pinterest & Reddit Ads", and by its own description it acts on those live accounts.